**Q: In the legal-clinic plugin, which command do I use when interviewing a client, and which one when I need to start a document?**

Use `/client-intake` for the client interview. In the legal-clinic plugin from Anthropic's anthropics/claude-for-legal repository, it produces a formatted case summary with issues spotted, conflict flags and triage.

For a first draft of a common document, use `/draft [doc type]`, replacing the bracketed text with the kind of document. An example is:

```
/draft eviction-answer
```

The command takes a practice-area template and fills it from the case notes. The plugin's ramp onboarding skill labels that result a "starting point, not final", so the student is expected to read the draft critically before showing it to the professor.